**Platforms for Claude support in the Foundation Models framework**

Claude support in Apple's Foundation Models framework works on iOS 27, iPadOS 27, macOS 27, visionOS 27 and watchOS 27. Anthropic announced the support on June 8, 2026 as a new Swift package that lets Apple developers call Claude through the framework, which is Apple's native way of accessing models from Swift.